When members are taken out of a group, the Claude Compliance API logs the event with the group's `group_id` and an optional `member_ids` list, available through `GET /v1/compliance/activities`. A removed service account appears in the list with its `svac_...` ID, and a removed user appears with a user ID. A user ID in the list does not prove earlier membership, because a requested member who was not in the group is also recorded as a user ID. The activity type is `group_member_removed`.